**Q: We buy all our AI through Microsoft Foundry. Can we get Claude Opus 5.6 there, and is there a catch?**

Yes, Claude in Microsoft Foundry was one of the platforms for Claude Opus 5.6 (`claude-opus-5-6`) when it launched on December 21, 2026. The others were the Claude API, Amazon Bedrock (`bedrock-runtime`), Claude Platform on AWS, and Claude Models on Google Cloud in both its Anthropic managed and Google managed forms.

The thing to verify is data retention. Claude Opus 5.6 requires 30-day data retention unless your organization is eligible to use this model with zero data retention (ZDR). Anthropic told two groups to check that they meet the requirement: organizations that use ZDR and organizations on a cloud platform. As a Foundry customer, you belong to the second group.